**Q: So I folded a subagent following the single-agent-loop-kit, and now my main agent uses one of its new tools to answer questions that belong to another subagent. It has stopped delegating them. What can I do?**

Anthropic's single-agent-loop-kit gives two fixes for this side effect of a fold, the change that turns a subagent into a skill and tools in the main agent. The first is to say in the tool description what the tool does not cover. The second is to fold or merge the neighbouring subagent next. Whichever you choose, the kit says to do it as its own variant, a separately scored run of the eval, and not to mix it into the run you have already measured.